Adding up daily distinct counts can count the same item on more than one day. The Claude API avoids that when Get Chat Project Usage, offered to Claude Enterprise organizations with a `read:analytics` key, aggregates a date range. A distinct field gets one of four treatments: an exact recomputation over the window, an approximation typically within 2%, a null, or an exact sum of per-day values for creation-event counts, which cannot overlap between days. Counters that are safe to add are totaled across the days. This behavior is rollup mode, which the `starting_date` parameter turns on.